**Q: I'm new to Claude for Government. I attached several big files to a long chat and got "Request too large." What does that mean, and what should I do?**

Your request went over the size limit for a single request. Claude for Government release 2026.10.14.1 changed the error for this case to a 413 `request_too_large` error, which applies to both chat requests and token-count requests. The "Request too large" message names two remedies: start a new conversation, or send fewer or smaller attachments. In your case, try the files in a fresh chat, or cut down how many you attach and how large they are.